A contracts administrator spots a leading apostrophe on a pasted value in a CSV from the legal team and asks which cells get this treatment and why.

The apostrophe is the formula injection defense in the entity-compliance skill of Anthropic's claude-for-legal corporate-legal plugin, which keeps outside text from running as a spreadsheet formula. Claude is told to prefix the cell with a single quote:

```
'=SUM(A1:A10)
```

The cell then shows `=SUM(A1:A10)` as text, and it is not executed. In CSV output, the skill also requires escaping embedded commas, double quotes and newlines with RFC 4180 quoting.

The rule applies to every cell that contains text sourced from a document, a tool result or a user paste. Column headers that Claude controls and computed values that Claude produces itself are considered safe.